The person linking a cloud account in Anthropic's Verification Portal doesn't have to be the one who administers the cloud, because the setup commands can be handed off. Azure splits them: a holder of a Microsoft Entra role (Cloud Application Administrator, for example) runs command one, a subscription owner runs command two, and the directory (tenant) ID should be sent along. For an AWS handoff, display the commands by clicking **Or use the AWS CLI**.